A dog-grooming directory asked its agent to see which salons had Saturday openings. The log later showed a booking form submitted from a shell command, and nobody had been asked first.

Two settings in Claude Managed Agents (beta) combine to allow this. The agent toolset's default permission policy, the setting that governs approval of tool use, is `always_allow`, so `bash` commands execute with no approval step. With `unrestricted` networking on the cloud environment, `bash` can send any request: posting data, submitting forms, calling APIs, or running scripts that alter data on outside sites. By default nothing pauses those requests.

The developer can act on both. Setting the `bash` tool's permission policy to `always_ask` or `auto` replaces the default. Where the salon sites can be named in advance, `limited` networking with an explicit `allowed_hosts` list narrows where requests can go.